A network technician at a water utility district gets a ticket from a developer: the terminal tool shows an agency address and then fails with `Could not resolve gateway host`.

In Claude Code connected to Claude for Government (early access), this message, or another connection error for the address shown, has two likely causes. Either the address in `forceLoginGatewayUrl`, the managed settings key that names the agency's gateway, is not the Claude for Government gateway address, or the device cannot reach it.

The technician first compares the address shown with the agency's real gateway address, which has the form `https://<claude-for-government-host>/gateway-api`, and corrects the managed settings if they differ. If the address is right, he restores the device's route to the gateway over HTTPS on port 443. After either fix, the developer restarts Claude Code.